**Create Federation Issuer endpoint (Claude API)**

`POST /v1/organizations/federation_issuers` is the Claude API's Create Federation Issuer endpoint. It registers an external OIDC issuer, also called an identity provider, that Anthropic will trust for workload identity federation in your organization through the RFC 7523 jwt-bearer grant. The call requires an OAuth access token with the `org:admin` scope, and the response is a `FederationIssuer` object whose `type` is `"federation_issuer"`.

```bash
curl https://api.anthropic.com/v1/organizations/federation_issuers \
    -H 'Content-Type: application/json' \
    -H 'anthropic-version: 2026-10-21' \
    -H "Authorization: Bearer $ORG_ADMIN_OAUTH_TOKEN" \
    -d '{
          "issuer_url": "https://token.actions.githubusercontent.com",
          "name": "github-actions"
        }'
```